**We fixed all our history-editing bugs to get Claude Opus 5.6 working. Do we face a stricter version of that on Fable 5.2?**

No. Claude Fable 5.2 looks for the same edits to earlier turns as Claude Opus 5.6, so code that already passes the prefix check on Opus 5.6 doesn't need to be tested again.

The rule itself still applies to any code you write later. Each request to Claude Fable 5.2 gets a prefix check, which fails when you change `system`, `tools` or earlier messages mid-conversation and then send thinking blocks back. A failed check returns a 400 error. Code coming from Claude Opus 5.5 should be tested for such requests before the switch.